Choosing the right spelling for a breakout room join or leave call in the Zoom Windows Meeting SDK depends on the user's role. For the room a participant was assigned to, the join takes no argument and the names end in "Bo": `JoinBo()` and `LeaveBo()`, found on the Attendee role's `IBOAttendee`. For a room picked by ID, the names end in uppercase "BO": `JoinBO(roomId)` and `LeaveBO()`, found on the Assistant role's `IBOAssistant`.

```cpp
bool success = attendee->JoinBo();          // assigned room
```

```cpp
bool success = assistant->JoinBO(roomId);   // room given by ID
```